An analyst connects Claude Code to her company's data warehouse through an MCP server. A helper, configured as `headersHelper`, supplies the authentication headers. Her token expires during long sessions, and her habit has been to quit and relaunch Claude Code whenever a tool call comes back unauthorized.

Since Claude Code 2.1.193 (June 25, 2026), the relaunch has been handled for her. That release improved MCP `headersHelper` authentication so that the helper re-runs and Claude Code reconnects automatically when a tool call returns 401 or 403.

Version 2.1.193 also added a startup notice for MCP servers that need authentication. The notice points at `/mcp`, the interactive MCP menu, so she learns at launch that a server is waiting for sign-in. She runs `claude --version` to confirm she is on 2.1.193 or later.